**How MCP scales without enlarging its technical leadership**

A growing workload in the Model Context Protocol (MCP) project is met by handing authority more clearly to Maintainers, Working Group Leads and Interest Group Facilitators, while the group with the final say on technical direction is not expanded to absorb it. Keeping that group limited is deliberate and protects a coherent technical vision. Its members occupy the community's highest level of trust. The MCP Contributor Ladder, SEP-2148, a Final proposal dated 2026-01-15, calls them Core Maintainers.